No error signals that a Claude Fable 5.2 or Claude Mythos 5.2 thinking block was discarded because a different, unlinked account produced it, so detection has to be requested. Once it is, the response names every discarded block in `input_transformations` and marks it with `reason: "organization_binding_mismatch"`. Two platforms provide this beta reporting: the Claude API and Claude Models on Google Cloud (Google managed). The way to turn it on is to send the beta header `thinking-binding-controls-2026-08-01`.